An inventory app for restaurants has Claude build a stock spreadsheet, and the developer's first idea is to search the reply text for something resembling a file identifier.

The identifier has a structured place in the response. Files made by an Agent Skill (packaged expertise such as the Excel Skill, `xlsx`) are reported by the code execution tool. For current tool versions such as `code_execution_20260521`, this Python SDK loop reads the ID from a Messages API `response`:

```python
file_id = None
for block in response.content:
    if block.type == "bash_code_execution_tool_result":
        if block.content.type == "bash_code_execution_result":
            for output in block.content.content:
                file_id = output.file_id
```

The first condition selects result blocks from the tool's Bash sub-tool. The second checks the type of the block's content before the loop reads `block.content.content`, whose items are the generated files. The resulting `file_id` is the value that the Files API needs for the download.